**Why a video subscription fails in a Windows Zoom Meeting SDK app**

A failed video subscription points to one of two conditions: the app has not entered the meeting, or it lacks permission to record. This is the explanation given by the Meeting SDK Windows reference in the partner-built Zoom plugin, part of the anthropics/knowledge-work-plugins repository. Order matters in the remedy, because subscribing must wait until recording is under way. The steps it lists are:

1. Make sure the status is `MEETING_STATUS_INMEETING`.
2. Begin raw recording with `StartRawRecording()`.
3. Use `CanStartRecording()` to check recording permission.
4. Subscribe after recording has started.